A brand-new workspace is needed for a trivia-night app's second product, and the team wants it to use the same encryption key record as the first. The developer's provisioning script authenticates with an API key and gets a 403 once it names that key.

External key requests change how data is protected, so the Admin API treats them as sensitive actions in a Claude Console organization. By default they call for an access token with the `org:admin` scope. Two groups of requests are covered:

- `POST /v1/organizations/external_keys` or `POST /v1/organizations/external_keys/{external_key_id}` creates or changes an external key.
- `POST /v1/organizations/workspaces` or `POST /v1/organizations/workspaces/{workspace_id}`, sent with `external_key_id`, sets a workspace's external key.

The script should create the workspace using the access token, with `ANTHROPIC_API_KEY` unset, because the SDK and the `ant` CLI send the key when both are set.